Making the case for why to buy and why now, along with a mutual action plan and a dated route to signature, is handled by `close-plan`. Facing an objection, a seller gets responses and proof points drawn from their own history through `handle-objection`. Against a named competitor, the play, win/loss patterns and battlecards come from `competitive-intelligence`. Changing an opportunity's stage, close date, next steps, amount or forecast category, shown as a before and after, is done by `update-opportunity`. Anthropic's Sales plugin files all four under Deals.